**Browser or terminal when testing an MCP server**

By default, starting the MCP Inspector brings up a web browser, and a developer reads the MCP server's tools and each call's result in the Tools tab. A developer who prefers the terminal loses no abilities: tool lists and results are printed there, with one request handled at a time. The command begins differently, as in this opening for a Python server, which the options for the request then follow:

```bash
npx @modelcontextprotocol/inspector --cli python path/to/server.py
```

The switch to the command line comes from `--cli`, added after `inspector`.